For a stargazing companion written in Python, the developer needs a way to remember that a chat summary is in flight, collect it later, and never block the observer's next question.

With the Anthropic Python SDK, background compaction (beta, select models) keeps that state in one variable: a `Future` while the request runs, `None` otherwise.

```python
executor = ThreadPoolExecutor(max_workers=1)
pending: Future[BetaMessage] | None = None

# when the conversation needs compacting
sent = len(history)
pending = executor.submit(
    client.beta.messages.create,
    model="claude-opus-5-6",
    max_tokens=16000,
    system=SYSTEM,
    betas=["compact-2026-09-04"],
    messages=history.copy(),
    compaction={"type": "summarize"},
)

# at the top of each turn
if pending is not None and pending.done():
    swap_in(history, pending.result(), sent)
    pending = None
```

`Future` and `ThreadPoolExecutor` come from `concurrent.futures`, and `BetaMessage` from `anthropic.types.beta`. `SYSTEM` is the system prompt. `swap_in` replaces the first `sent` messages with the summary if `stop_reason` is `"compaction"`. Resetting `pending` allows a later compaction request.